`left_click`, `type` and `screenshot` are member tools (individual actions) of Claude's computer use toolset, `computer_toolset_20260801`. Whatever arguments a call needs are found in the `input` object of its `tool_use` block. A `left_click` call supplies a `coordinate` array, a `type` call supplies a `text` string, and a `screenshot` call is made with an empty object. The three lines below show those `input` values in that order:

```json
{ "coordinate": [512, 742] }
{ "text": "pictures of cats" }
{}
```